Whether the 400 error for a failed prefix check on Claude Fable 5.2 and Claude Mythos 5.2 needs your attention depends on what assembles your requests. That error arises when content ahead of a thinking block was changed after the block was generated. Developers have nothing to change for it when requests are built by Claude Code, claude.ai, Claude Managed Agents, or the Claude Agent SDK.